# Comparing four sections of the audit justification

The Prior Authorization Review skill (anthropics/healthcare repository) writes an audit justification document with eight sections beneath its disclaimer header. In order, they are Executive Summary, Medical Necessity Assessment, Criterion-by-Criterion Evaluation, Validation Checks, Decision Rationale, Documentation Gaps (only if gaps exist, each with criticality and impact), Audit Trail and Regulatory Compliance. Four of them are compared below.

| Section | Organized by | Contents |
|---|---|---|
| 3. Criterion-by-Criterion Evaluation | Coverage criterion | Policy requirement text, status with a visual indicator, confidence percentage, numbered supporting clinical facts, clinical rationale |
| 4. Validation Checks | Type of check | Provider verification, diagnosis code table, procedure code table, each with its source |
| 7. Audit Trail | Sources, times, metrics | MCP connectors and data sources consulted, review timestamps, quality metrics |
| 8. Regulatory Compliance | Checklist | Decision Policy Matrix checklist, plus appeals process information where applicable for DENY decisions |

Section 3 concerns clinical judgment. Each criterion receives one of three statuses, MET, NOT_MET or INSUFFICIENT, and the rationale explains why.

Section 4 concerns identifiers and codes. Provider verification is attributed to the NPI MCP Connector, ICD-10 diagnosis code validation with billable status to the ICD-10 MCP Connector, and CPT/HCPCS procedure code validation to the CMS Physician Fee Schedule.

Section 7 describes the review itself. Its timestamps are request received, assessment completed and total review time. Its quality metrics are clinical extraction confidence, overall assessment confidence and average criteria evaluation confidence, so confidence appears per criterion in section 3 and as an average in section 7.